**Leaked versus lost: is the recovery the same for Claude Linked billing tokens?**

The two cases differ. In Claude Platform Linked billing (Claude Platform OAuth, beta), whoever holds a customer's access token can bill that customer until the token expires. For a leaked token, unlink the customer first and then link them again. For a refresh token that you merely lost, skip the unlink and link the customer again. To make leaks less likely, keep each customer's access token, refresh token, and the expiry times of both in a secret store that can be read only by the service that performs refreshes.